**A Ruby service still sending the old Files header**

If a Ruby service's file calls keep carrying `files-api-2025-04-14` with no beta names passed, it is likely calling the beta namespace on an Anthropic Ruby SDK release before 1.67.0. The same happens in the Python SDK before 1.2.0 and the TypeScript SDK before 0.122.0. In these three languages the beta namespace is `client.beta.files`, with betas given in `betas`. Upgrading stops the header, and so does moving regular Files API calls to the stable namespace, `client.files`.